The cost dashboard for a pharmacy chain's internal help desk logs one row per API call and prices it as Claude Sonnet 5.6 usage. That assumption stopped being safe once the team had the Claude API retry declined requests on other models.

The retries come from server-side fallback, a beta (header `server-side-fallback-2026-07-01`) that acts on safety classifier refusals when a request includes `fallbacks`. One request can then hold several attempts, each a run on a different model. A list names 1–3 fallback models, each tried once, in order. The response reports how each attempt is billed, so the dashboard should record attempts instead of calls.

Estimates need care too. Each attempt's `max_tokens` limits only its own output, so a stream's total can be higher. The fallback model doesn't read the first model's prompt cache. Token counting doesn't accept `fallbacks`, so count with each model's ID.